A test-driven task in a Claude Code cloud session takes longer to run than a simple code change, since Claude writes tests and then iterates on the code until they pass. The session runs on cloud infrastructure, so you can let it complete in the background. When you review the pull request, both the tests and the implementation are ready, and the passing tests give you confidence that the solution works.